After a site reliability engineer edited the network allowlist in her Claude apps gateway configuration, the gateway refused to come back up. She had put `{ "host": "*", "tools": ["WebFetch"] }` under `coworkEgressAllowedHosts`, the earlier name of the egress allowlist key for Claude Desktop on third-party (3P).

A Claude apps gateway doesn't start when objects or `$packageManagers` appear under that earlier name, so they must come out. Under the name `allowedEgressHosts`, the gateway starts with a warning and passes the entries on. That move has a cost for old clients: Claude Desktop versions before 19.28495.0 ignore the name and treat the list as unset. Sandbox shell commands and Web Fetch in the Claude tab then reach no host, and nothing limits which sites Claude opens in the built-in browser. Object entries themselves need Claude Desktop 20.3155.0 or later.